**Choosing the workspace in the app integration form**

*The Create app integration form has a Workspace dropdown. Does it matter which one I pick? I figured I'd choose anything and tidy up later.*

It matters, and there is no tidying up later. An app integration, the Claude Console record that registers your app for App Attest, belongs to exactly one workspace, and that choice can't be changed after creation. The selected workspace is billed for the app's usage.

Check one setting first: App Attest doesn't work in a workspace where Anthropic Human Review is turned off, so avoid such a workspace. These rules apply when you authenticate with `.appAttest(clientID:)` in Claude for Foundation Models, the beta Swift package for Apple's Foundation Models framework on the OS 27 releases.